Fifteen metrics make up the score that each model receives in the testing system shared across Zendesk products. The tests use agents resembling those that customers really write, and every new model release prompts another run. Models from Anthropic and from other providers went through this system during selection for Zendesk's custom agents, work done by the team of Abhinay Kathuria, Zendesk's Director of AI/ML.